**`OTEL_RESOURCE_ATTRIBUTES` for end-user attribution in the Claude Agent SDK**

`OTEL_RESOURCE_ATTRIBUTES` is an environment variable whose key-value pairs become OpenTelemetry resource attributes on the telemetry a Claude Agent SDK agent emits. Setting it on each `query()` call with keys such as `enduser.id` and `tenant.id` makes tool calls and MCP (Model Context Protocol) activity attributable to the application's end users. The variable reserves commas, spaces, and equals signs, so every value must be percent-encoded before it is interpolated into the string. Python code can use `quote` from `urllib.parse` for this, and TypeScript code can use `encodeURIComponent`.